A distributor or reseller that wants detailed information on one invoice calls `GET /commerce/invoices/{invoiceNumber}` (`getInvoiceDetail`) in the Zoom Commerce API. Retrieving all of its billing documents uses `GET /commerce/billing_documents` (`getAllBillingDocs`), and fetching the PDF for a billing document ID uses `GET /commerce/billing_documents/{documentNumber}/document` (`downloadBillingDoc`). These three GET operations make up the Billing tag in the Commerce reference of the Zoom plugin in anthropics/knowledge-work-plugins.